For a podcast show-notes generator, a developer logs only the text pieces of each Claude Messages API stream. When a draft ends abruptly, the logs hold no clue about why, and he has been guessing from the length.

The answer is in an event he skips. When a safety classifier stops a response, Claude Platform ends it as a streaming refusal, and the Messages API reports this on the `message_delta` event. That event carries `stop_reason` set to `"refusal"` and a `stop_details` object with two descriptive fields, `category` and `explanation`. A `message_stop` event follows and ends the stream.

The logger should record `stop_reason` and `stop_details` from `message_delta`. Because the stop reason comes only at the end, nothing earlier in the stream supplies it. Both `category` and `explanation` can be `null`, so the log format has to accept empty values there.